**"The import can’t start until a one-time download finishes": meaning**

"The import can’t start until a one-time download finishes" is a message in the import wizard of Claude Desktop on third-party (3P). It appears when two things are true: the computer has no version of the Claude CLI binary (the helper program that runs imports) that can import a claude.ai export, and the download of that binary isn't finished. For people who sign in to claude.ai to fetch the export, it can show right after clicking **Fetch export**, under **Couldn’t fetch your export**.